Implementing sign-in with Claude Platform OAuth (beta) takes two references, used side by side. The general one covers endpoints, parameters, scopes, OAuth tokens, lifetimes and errors, and it still applies. The other is specific to sign-in requests and takes priority on any point of disagreement between them. That higher-priority reference is titled "Sign-in scopes, tokens, and claims".